**A minimal `gateway.yaml` for Claude apps gateway**

`gateway.yaml` configures Claude apps gateway, the self-hosted gateway for Claude Code. The minimal file contains `listen`, `oidc`, `session`, `store`, `upstreams` and `auto_include_builtin_models`. Substitute your own `public_url`, `oidc` and `upstreams` values. Secrets are read through `${ENV_VAR}` expansion, so the file can be kept in version control.

```yaml
listen:
  host: 0.0.0.0
  port: 8080
  public_url: https://claude-gateway.internal.example.com

oidc:
  issuer: https://login.example.com
  client_id: 0oa1example2
  client_secret: ${OIDC_CLIENT_SECRET}
  allowed_email_domains: [example.com]
  userinfo_fallback: true

session:
  jwt_secret: ${GATEWAY_JWT_SECRET}        # openssl rand -base64 32
  ttl_hours: 1                             # session lifetime

store:
  postgres_url: ${GATEWAY_POSTGRES_URL}

upstreams:
  - provider: bedrock
    region: us-east-1
    auth: {}

auto_include_builtin_models: true
```